Marisol runs a small catering company and keeps her costing in one large spreadsheet. Whenever she wants help, she copies a few cells into a chat window, describes the other tabs from memory, and gets answers that miss how the pieces depend on each other.

Claude for Excel removes that copying step. It puts Claude inside the spreadsheet workflow as a sidebar, and that sidebar can read the entire workbook: all of the tabs, all of the formulas and the relationships between cells. Marisol can type requests in plain language and get three kinds of help. Claude can explain what is already there, fix what is broken, and extend the workbook with new calculations. Claude for Excel is available on all paid plans, and she can begin by asking, "Walk me through this workbook."